The Models API is the part of the Claude API that reports model capabilities and token limits programmatically. Its List Models endpoint, the `models/list` method, returns information about the available models. For every available model, the response includes three items of this kind: `max_input_tokens`, `max_tokens` and a `capabilities` object. An application can read these fields at run time to learn a Claude model's limits and which features it supports.